A freelance web developer builds dashboards with Vuetify and has started handing routine work to an AI assistant. She wonders whether the framework's own ecosystem offers a way for the assistant to consult its documentation, so that she doesn't have to rely on a third-party wrapper or run a server on her laptop.

Vuetify MCP answers that. It is listed among the plugins on the Claude marketplace and is the official hosted Model Context Protocol (MCP) server for the Vuetify ecosystem. Its tagline reads "Official Vuetify docs, APIs, and bins for AI agents." Because the server is hosted, she connects to it instead of running it herself. The listing at https://claude.com/marketplace/plugins/vuetify-mcp has an "Add to Claude" button, and the server itself is reached at https://mcp.vuetifyjs.com/mcp.